**Lecture notes: dispatching browser toolset calls**

Browser use on the Claude API can be implemented in two ways. The SDK offers a browser toolset class (beta) that the tool runner can drive, and Python and TypeScript projects should begin there. These notes cover the other way, in which your own executor handles the `browser_toolset_20260801` calls.

*Choosing the action.* Each call is a `tool_use` block marked `"toolset_name": "browser"`. Its `name` is the member tool, for example `navigate` or `left_click`, and its `input` holds only that member's parameters. A lookup table keyed on `name` is therefore enough. In pseudocode:

```text
failed = false
for each call in this turn, in order:
    if failed:
        answer is_error: true, "Not executed: an earlier action in this turn failed."
    else:
        run handlers[call.name] with call.input
        on success: answer with the outcome
        on failure: answer is_error: true with a description; failed = true
    every answer echoes "toolset_name": "browser"
send all answers in the next user message
```

*Counting answers.* Turns often contain several calls. The loop produces one `tool_result` per call, even for calls it skipped, because leaving any call unanswered causes the next request to be rejected.

*Matching handlers to configuration.* `file_upload`, `read_console` and `read_network` are disabled by default, as is `javascript_exec`, which runs with the page's full privileges and is only for sessions without credentials. Enable a member through `configs` only after its handler exists and only when the task calls for it. An agent that diagnoses page errors might add a `read_console` handler and then send:

```json
{"type": "browser_toolset_20260801", "configs": {"read_console": {"enabled": true}}}
```